The AI Fluency for pK-12 Train the Trainer course materials on Claude Academy carry a 2026 copyright held by two organizations, Anthropic and the American Federation of Teachers. The license under which the materials are released is CC BY-NC-SA 4.0.